**Q: A call to the SDK's message thread helper threw an API error. I assumed it kept my messages queued for the next call, but Claude never saw my tool result. What happened?**

The helper discarded them. With message threads, the Messages API beta for keeping a conversation on the server, a call to the SDK's thread helper can fail before any response starts, and an API error counts as such a failure. When that happens, the helper drops the messages you passed to that call. Send them again yourself. This matters for async tools: if the failed call carried a late result (an async call's output delivered on a later request), pass that result in again, so hold on to it until the call gets through.